Only the invoice revealed that something odd had happened in last week's eval of a furniture-assembly instruction rewriter. The results file listed one graded row per manual, everything looked tidy, and yet the Claude API charges suggested far more calls than rows. The retry wrapper had been swallowing 429 and overloaded errors without leaving a trace.

An eval runner for a Claude app should make retries visible. Whenever it retries a call, it records the retry count together with the attempt. Attempts that never produced a scorable output get a line in the `errors.jsonl` sidecar, and that line carries the retry count too. Anyone reading the data can then compare attempts run with attempts scored, so the difference appears in the results and not only on the bill. The retries themselves use jittered backoff and a capped number of attempts.